**Internal use compared with open source release under `/oss-review`**

One codebase can get very different results from the `/oss-review` skill, the license check in the ip-legal plugin of Anthropic's claude-for-legal repository, depending on whether it stays inside the company or is released as open source.

| Question | Used internally only | Prepared for open-sourcing |
|---|---|---|
| GPL code is included | A GPL library with no redistribution rates 🟢 Low, because this deployment model doesn't trigger the copyleft | Embedded GPL code rules out an MIT release; the combined work must be GPL |
| Outbound check | Not applicable | The chosen release license must be compatible with every embedded dependency's license |

The 🟢 Low rating has one other use: permissive licenses whose obligations are already satisfied.

A release brings further confirmations. The LICENSE file must be present and correct, a NOTICE file must list required attributions (Apache-2.0 and others), and third-party license texts must be bundled where required. The repo history is checked for proprietary or confidential code, customer data and embedded credentials, none of which should be there. The project's name is checked against trademark and brand policy, a matter separate from the copyright license.

The skill's 🟠 High rating covers unmet obligations and unclear licensing. It applies to weak copyleft (licenses such as LGPL or MPL) when the team hasn't set up for obligations like file-level disclosure or NOTICE requirements. It applies to a dual-licensed package when it is ambiguous which license was chosen. A package whose license file and file headers disagree is also 🟠 High.